Someone who wants to make a website or an online store, get a domain for it, and manage the whole thing on Wix can find a matching entry in the Claude marketplace on claude.com. Those three goals make up the tagline of the Wix connector, whose marketplace page offers an option labeled "Add to Claude".